The CrowdStrike Falcon Fusion plugin for Claude handles concerns adjacent to its core work of building Falcon Fusion workflows. One is HTTP actions that call external APIs with credential config references, and its marketplace listing names VirusTotal, Slack and PagerDuty as such APIs. Another is inline Python scripts, which run directly in the workflow engine.